An admin who wants to turn Routines on or off for Claude Code on the web has two routes as of release 2.1.280. One is to open Admin settings, then Capabilities, then Remote sessions, where that release placed the control. The other is to follow the link on the Claude Code admin page, which leads to the same Routines on/off setting.